Blank titles have started showing up in a manufacturing company's internal browser for exported claude.ai chats. Opening one shows messages with nothing in them, and the sync code has logged each as an ordinary update.

Users deleted these chats in claude.ai. When that happens, the message content, attached files, tool-generated files and artifacts (structured documents Claude generates inside a chat) are deleted with the chat, apart from documented exceptions for content that remains after a delete. The Compliance API, whose chat endpoints are limited to Claude Enterprise organizations, still lists the chat. Its `deleted_at` is populated, its `name` is empty, and its messages are returned without content.

The sync code should check `deleted_at` on each item from `GET /v1/compliance/apps/chats`. A `null` value means the user has not deleted the chat. A populated value means no content is left to fetch, so the record should be treated as deleted rather than updated.